A school district's web administrator has Claude check the staff portal's dependencies every night. Today she has two needs: she wants a check right now, before a noon deploy, and she wants the job quiet over the two-week break without rebuilding it in January.

Both controls are on the detail page of her Claude Code cloud scheduled task, reached by clicking the task at claude.ai/code/routines. **Run now** starts a run immediately, without waiting for the next scheduled time. The on/off switch at the top of the page pauses or resumes the schedule. A paused task keeps its configuration but doesn't run until she turns it back on, so she flips the switch off before the break and on again afterward, with no need to delete anything. Cloud scheduled tasks, formerly routines, are in research preview and available on Pro, Max, Ultra, Team, and Enterprise plans.